**How much citing does the brief-section-drafter skill expect in a draft?**

All of it gets cited. The brief-section-drafter skill, part of the litigation-legal plugin in Anthropic's claude-for-legal GitHub repository, has a workflow step titled "Cite everything." It tells Claude to attach a record cite to every fact, meaning a Bates number, a deposition reference by page and line, or an exhibit. Each legal proposition needs a case cite with a pincite, the pinpoint reference to the specific place in the opinion. The instruction covers every fact and every proposition in the draft brief section, not just the important or disputed ones.